**Q: In Triple Whale's system, what decides how a given business question gets analyzed?**

A: That job belongs to the Step Planner. Anthropic's case study on Triple Whale, an ecommerce company that builds AI agents for brands, describes the Step Planner as a Claude-powered component that determines the optimal analytical strategy for each business question, so that the analysis follows the appropriate approach. It is one of four components the case study lists in Triple Whale's agent system. The other three are the Agent Library of pre-built agents, the Deep Dive Agent Swarm for multi-agent orchestration, and MOI Chat for natural-language queries.